# Worked Example: A Starter Agent with `anthropic_beta_agent`

The reference documentation for the Anthropic Terraform provider (`anthropics/anthropic`, public beta) illustrates `anthropic_beta_agent`, the resource for a Claude Managed Agents `agent`, with this configuration:

```terraform
resource "anthropic_beta_agent" "example_beta_agent" {
  model = {
    id     = "claude-opus-5-5"
    effort = { high = {} }
    speed  = "standard"
  }
  name        = "My First Agent"
  description = "A general-purpose starter agent."
  metadata    = { foo = "bar" }
  multiagent  = { multiagent_20261001 = { workflows = { enabled = {} } } }
  system      = "You are a general-purpose agent that can research, write code, run commands, and use connected tools to complete the user's task end to end."
  tools       = [{ agent_toolset_20260401 = {} }]
}
```

Two of the seven arguments are required: `model` and `name`, the agent's human-readable name. The other five are optional.

The `model` object selects `claude-opus-5-5`, sets effort to `high` and asks for `"standard"` speed. Effort is written as a nested block with an empty body, `{ high = {} }`. The same empty-object style appears in `multiagent`, the multiagent orchestration configuration, where `multiagent_20261001` contains `workflows`, which contains `enabled = {}`.

`tools` is a list of the tool configurations available to the agent, and here it has a single entry, `agent_toolset_20260401`. Anyone extending that list has a ceiling to respect: an agent may have at most 256 tools, counted across all of its toolsets.

`metadata` carries one pair, `foo = "bar"`. The argument is a map of arbitrary strings with room for 16 pairs. Each key can be up to 64 characters long and each value up to 512, so the example could gain 15 more pairs before reaching the limit.